**New to this, so bear with me. The artifact metadata from the Claude Compliance API has both an `id` and a `version_id`. Am I right that these identify different things and aren't just duplicates?**

Yes, they are two separate string identifiers in the `ArtifactRetrieveResponse` object. The `id` field is the artifact ID and looks like `claude_artifact_abc123`. The `version_id` field is the artifact version ID and looks like `claude_artifact_version_abc123`.

The prefixes in those examples show the difference, since the version identifier includes the word `version`. The distinction matters when building requests, because the Compliance API's artifact endpoints take an `artifact_version_id` in the path.